**Reference: The 14 Tools of the Constant Contact App for Claude**

The Constant Contact app's listing in the Claude marketplace names 14 tools. The listing presents them as a single list of names. Grouping them by what their names refer to gives four sets.

| Group | Tools | Count |
|---|---|---|
| Preview, readiness and scoring | `check_campaign_schedule_readiness`, `get_campaign_html_preview`, `public_render_subject_line_score` | 3 |
| Email campaigns | `createEmailCampaignUsingPOST`, `renameEmailCampaignUsingPATCH`, `updateEmailCampaignActivityUsingPUT` | 3 |
| Lists and contacts | `createList`, `putList`, `bulkImportContactsJSON` | 3 |
| Addresses | `getPhysicalAddress`, `putPhysicalAddress`, `addPhysicalAddress`, `retrieveEmailAddresses`, `addAccountEmailAddress` | 5 |

Addresses form the largest group, with five tools. Three of them concern a physical address (`getPhysicalAddress`, `putPhysicalAddress` and `addPhysicalAddress`), and two concern email addresses (`retrieveEmailAddresses` and `addAccountEmailAddress`).

Each of the three email campaign tools carries an HTTP method at the end of its name. Creating a campaign is paired with POST, renaming one with PATCH, and updating a campaign activity with PUT.

The naming style is not uniform across the app. The first group is written in snake_case, with words joined by underscores, as in `public_render_subject_line_score`. The other eleven tools, including `createList`, `putList` and `bulkImportContactsJSON`, are written in camelCase, with capital letters marking new words.